The product owner of a remote design studio's video app asks for text chat, a shared drawing board and recordings, and the developer wonders where those live. In the Zoom Video SDK for Web, each is a feature client, an object obtained from a getter on `VideoClient`. The Zoom plugin, a partner-built Claude plugin in Anthropic's knowledge-work-plugins repository, lists them: `getChatClient()`, `getCommandClient()` (which returns a `CommandChannel`), `getRecordingClient()`, `getLiveTranscriptionClient()`, `getLiveStreamClient()`, `getSubsessionClient()`, `getWhiteboardClient()`, `getBroadcastStreamingClient()`, `getRealTimeMediaStreamsClient()` (the RTMS client) and `getLoggerClient(options?)`, the only one of these that takes an argument. For the studio's request, three calls give the developer the starting objects:

```typescript
const chat = client.getChatClient();             // ChatClient
const whiteboard = client.getWhiteboardClient(); // WhiteboardClient
const recording = client.getRecordingClient();   // RecordingClient
```